`/color` is a Claude Code slash command that sets the color of the prompt bar for a session. It was added for all users in Claude Code 2.1.75, released March 13, 2026. The same version extended `/rename`, so that the name given to a session with that command was displayed on the prompt bar.

```
/color
/rename
```